**Q: Is there a Rust client for the Claude API, or do I hand-roll HTTP? And what's the full language list?**

A Rust SDK exists, and it is in beta. The Claude API has client SDKs for eight languages: Python, TypeScript, C#, Go, Java, PHP, Ruby, and Rust. Rust is the one marked as beta.

Direct HTTP remains an option, since the Claude API is a RESTful API at `https://api.anthropic.com`. An SDK does save work, though. The Ruby SDK, for example, has an auto-paginating iterator that walks through every session in the Sessions API (a beta API for Claude Managed Agents):

```ruby
client.beta.sessions.list.auto_paging_each
```

The client SDK overview is at https://platform.claude.com/docs/en/cli-sdks-libraries/overview.